**Session events as evidence in grant tests 1 and 2**

Session events decide the first two tests of a workload authorization grant (beta) in self-hosted Claude Managed Agents, where a `wag` vault credential lets the server get an agent's OAuth token. In test 1, the session has only the vault with that credential and is asked for an MCP tool; confirm the call if it waits. Success is an `agent.mcp_tool_result` event containing the tool's answer. Test 2 repeats this without any vault, and it passes when a `session.error` event shows `no credential is stored` for the MCP server's entry.